Output is contained in the value that an application saves between a paused Messages API request and the request that continues it, yet the holder of that value can't read it. The application's job is to keep the value and pass it back within 24 hours, after which it expires. This opaque value is the resumption token of Resumable Messages, a beta feature available on select Claude models.